The copywriter at a bicycle-parts retailer has softened the wording of a product-description plugin twice, convinced that the automatic check disliked a phrase. The developer finally reads the response: `status` is `errored` and `reason` is `scan_invalid_archive`.

With this Plugins API error, the content scan refused the version's archive or could not process it. It never checked what the files say, so the error is no verdict on the wording. Running the scan again does not help either.

The archive has to be fixed by changing the files and storing a new version. Causes include very repetitive content and two file paths that differ only in letter case, Unicode normalization, or trailing dots and spaces. For a clash such as `Read.md` and `read.md`, which can happen in a plugin synchronized from Git, she renames one file.